"Practice area mix" is an early setup question in the IP Counsel Plugin (`ip-legal`) from Anthropic's claude-for-legal repository. The plugin asks which IP areas the user actually works in, offering trademark, patent, copyright, trade secret, open source, or all. It then skips questions for areas the user doesn't practice. A configuration can hold multiple areas in parallel, and each skill asks which area applies when that isn't obvious from what the user pastes.